A compile error appears in C# when a bare `[...]` list is assigned to `Fallbacks` on a `client.Beta.Messages` request in the Anthropic SDK. Wrapping the list in `new(...)` resolves it:

```csharp
Betas = ["server-side-fallback-2026-07-01"],
Fallbacks = new([new("claude-opus-4-8")]),
```

Here the developer has chosen `claude-opus-4-8` by name as the model that handles a refusal. Naming models this way is the array form of server-side refusal fallback. It shares its beta with the `"default"` form and is documented for the Claude API and Claude Models on Google Cloud (Anthropic managed) only.